Only archive access is offered by API for Zoom's AI Companion Panel, while five other AI Companion features have API access marked as available. Live transcripts need the RTMS SDK; controlling AI features during a meeting needs the Meeting SDK; finished transcripts are fetched from Cloud Recording in the REST API; and the REST API also serves summaries and conversation archives. This breakdown appears in the Zoom plugin's AI Companion Integration guide, in Anthropic's `knowledge-work-plugins` repository.